**How exactly does Voyage AI turn float values into the packed bytes for `binary` and `ubinary`? I need to decode them, and I assumed `binary` was ordinary two's complement.**

It uses the offset binary method instead. On supported Voyage AI models, binary quantization (chosen through `output_dtype`) maps values less than or equal to zero to 0 and positive values to 1. Eight bits are then packed into one integer, with the leftmost bit as the most significant.

Take the values -0.03955078, 0.006214142, -0.07446289, -0.039001465, 0.0046463013, 0.00030612946, -0.08496094, and 0.03994751. They quantize to 0, 1, 0, 0, 1, 1, 0, 1, which packs to 01001101.

With `ubinary`, the sequence converts directly to the unsigned integer (`uint8`) 77. With `binary`, it is the signed integer (`int8`) -51, calculated as 77 - 128 = -51.